Sessions in a home-renovation planner open with casual talk about paint and later turn to budgets and scheduling. The developer wants Claude Sonnet 5.5 to work harder only in that second half. The Claude Messages API offers two ways to run later turns at a different effort level, effort being the control over how many tokens Claude spends on a response. The first is a per-message effort change, made with a `system` message in `messages`, and it keeps the prompt cache. The second is a new top-level `output_config.effort` value on the next request, which can invalidate all or part of the prompt cache. Claude Sonnet 5.5 accepts the per-message form on supported platforms. It requires adaptive thinking there: with `thinking: {"type": "between_tools"}`, a per-message effort at a different level returns a 400 error.